The `ping` event of a Claude Messages API stream consists of an event name and a data object that holds only its type:

```sse
event: ping
data: {"type": "ping"}
```

Neither its count nor its position is fixed. A response might include any number of them, dispersed throughout, and one can land between a block's `content_block_start` and that block's first `content_block_delta`. A client reading the server-sent events directly can't assume that a delta comes right after a block opens.